**Q: Any nonzero exit from a Claude Code hook blocks the action, correct? I was going to use exit 1.**

That won't block anything. Exit code 2 is the blocking error; other nonzero codes are non-blocking. A Claude Code hook is a command that runs automatically on a session event, and its exit code sets the basic outcome in one of three ways:

- **0** signals success. Stdout is either processed for JSON or added to context.
- **2** signals a blocking error. The action is prevented, and stderr becomes the error message.
- **Any other code** signals a non-blocking error, with stderr shown in verbose mode.

To stop an operation, write your explanation to stderr and exit with code 2.